**Troubleshooting: a mobile device gets no Anthropic API credentials through Apple App Attest**

*Symptom.* An attested mobile device presents an Apple App Attest assertion in exchange for Anthropic API credentials, and the exchange appears to fail.

*Where to look.* The Claude Compliance API records such attempts in its activity feed under the type `platform_app_attest_authentication`. Narrow the feed to that type:

```
GET /v1/compliance/activities?activity_types[]=platform_app_attest_authentication
```

A page can hold fewer than `limit` records while `has_more` is `true`, so continue paging until `has_more` is `false`.

*Check the result first.* The record documents an attempt, which is not the same as a success. Open the `status` object: `outcome` tells whether the token exchange succeeded or was denied, and `reason` supplies a short reason code when it did not succeed. The `status` object is optional and can be null.

*Check what the device presented.* The optional `event_data` object describes the attempt through three optional fields:

- `external_client_id` is the registered external client that the device presented, for example "clid_01HXZ4J2N8K5P7R9T3V6W1Y4M0". Compare it with the client that the app is supposed to use.
- `kid_hash` is a truncated hash of the device's attested key identifier, not the identifier itself.
- `workspace_id` is the tagged ID of the workspace to which the minted token is bound. It is the field to read when the exchange succeeded but the token seems tied to an unexpected workspace.

*Correlate the attempt.* When present, the top-level `request_id` is the Anthropic API request identifier, provided so that the activity can be matched with the request behind it.